An animation studio runs Claude Desktop through a third-party provider, and its artists use Linux workstations. The systems administrator has built an in-house plugin and is tired of walking from desk to desk to help each artist add it.

Organization plugins, meaning plugins that administrators provide for the app to install, fit this need. For third-party deployments, Claude Desktop v18.35363.2 (2026-12-04) added them on Linux. The administrator places the plugin in this directory on the workstations, and Claude Desktop installs it:

```
/etc/claude-desktop/org-plugins
```

The same release helped administrators who lock plugin files against edits: organization plugins with read-only folders began to install on macOS and Linux too. The studio's administrator can therefore keep the plugin's folders read-only.